`/onboarding` is the slash command that invokes the onboarding skill in Anthropic's HR plugin (`human-resources`, in the GitHub repository anthropics/knowledge-work-plugins). The skill writes its usage as follows:

```
/onboarding $ARGUMENTS
```

The argument hint in the skill's front matter shows what the user is expected to type in place of `$ARGUMENTS`, namely the new hire's name and role:

```
argument-hint: "<new hire name and role>"
```